**I cleared our Claude Code settings in the claude.ai console so our MDM policy would take over, but some developers still have the old `model`. Did the clear fail?**

Probably not, since two delays apply when you clear server-managed settings (Teams and Enterprise plans) to fall back to endpoint-managed settings, the ones deployed to devices through MDM or managed settings files. Each machine keeps its cached settings until its next successful fetch, so a machine that hasn't fetched yet still has the old policy. Separately, keys that apply only at startup, and `model` is one of them, remain in effect until the developer restarts Claude Code. Ask an affected developer to restart and then run `/status`, which shows the managed source that is active.